**Q: I'm pushing OpenTelemetry settings to Claude Code through our managed settings file. What happens if a developer already has their own OTLP variables exported?**

On Claude Code v2.1.217 or later, the managed value wins. When an administrator sets an `OTEL_EXPORTER_OTLP_*` variable in managed settings, Claude Code drops the developer-set variables that conflict with it at startup and writes a warning to the debug log. Which variables get dropped depends on whether you set an endpoint, a protocol, or a credential. To see the warning, start Claude Code with `claude --debug-file <path>` and read that file.

One exception applies: these locking rules don't describe sessions that export to the collector configured in the Enterprise Admin Console. For those sessions, you change the destination in the console's **OTLP endpoint** field.